**My subject lines keep getting chopped on mobile. I figured the Email Marketing for GoHighLevel plugin only fixes the subject and leaves the preview text alone. True?**

It works on both. The improve-email-subject skill in MakeBox's Email Marketing for GoHighLevel plugin for Claude improves email subject lines and preview texts alike. Its stated aim is to make them clear, honest and short, and to keep them from getting cut off on a phone, which is the problem you describe. The skill is meant for requests such as a better subject line or subject line ideas.